**Q: I'm mapping Compliance API setting types to readable labels and got stuck on `claude_data_live_sharing_enabled`. What does it control, and why is `previous_value` sometimes null?**

It stands for the Claude Data live sharing setting. That setting lets a member show the viewers of an artifact results that come from the member's own connection. The entry turns up in the `updates` array of a `ClaudeOrganizationSettingsUpdated` activity, returned by `GET /v1/compliance/activities`, when the setting changes for the organization.

Its `current_value` and `previous_value` are optional booleans or null. When `previous_value` is null, the organization had not set the setting before this change, so its default applied. Label that case as "default" in your mapping, since null here doesn't mean the same thing as false.